A search feature and a summarization feature that authenticate with the same Claude API key produce one mixed stream of traffic in the organization's reports. Measuring either feature alone first requires giving it a dedicated key or workspace. Once that boundary is in place, the Usage and Cost Analytics API can be scoped to it with `api_key_ids[]` for keys or `workspace_ids[]` for workspaces, applied to the usage and cost reads alike. Claude Enterprise organizations are an exception: they cannot split these reports by API key or workspace.